**Enterprise Frontier Safeguards: eligible, then active**

Enterprise Frontier Safeguards (EFS), in beta, reaches a company in two stages on Claude Platform, Claude Platform on AWS and Claude Models on Google Cloud (Anthropic managed). First, Anthropic approves the application, which makes the company eligible and nothing more. Second, the company accepts the terms and sets up a workspace. Both of those actions are needed, and EFS remains off until they are complete.